A freelance developer named Tobias added one-click buttons to an inbox assistant and labeled them "Send email" and "Archive emails". His tester refused to click either one, because she could not tell what would be sent or what would disappear.

The email-agent demo for the Claude Agent SDK treats those two labels as examples to avoid. Its Actions, the executable operations that a user triggers with one click in the chat, are meant to be precise and context-rich. "Send email" and "Archive emails" are too generic.

Tobias can rewrite his buttons after the patterns that the demo's Actions Specification (v2) approves:

- "Send payment reminder to ACME Corp for Invoice #2024-001 (15 days overdue)"
- "Archive newsletters from TechCrunch, Morning Brew, and Hacker News older than 30 days"

These wordings name the company, the invoice number, the newsletter senders and the age cutoff, so his tester can see the operation before clicking.